Six months after her team released a ticket-routing assistant, operations engineer Mei-Ling hears from agents that it seems worse than it used to be. The team tested it carefully ahead of release but has run no checks since, and she wants training that deals with a system already serving users.

Claude Academy's course "Introduction to evals" (evals being evaluations, or tests of model output) has a part for this stage, titled "After launch". It contains a single lesson: "Evals in production: CI, batch, and drift". The title names three topics, which are CI (continuous integration), batch, and drift.

Mei-Ling can find the course at academy.claude.com and look under the "After launch" heading in the lesson list. The lesson comes after the three "Before launch" lessons and directly ahead of the course quiz.